**Secondary sources in `reg-feed-watcher`**

The `reg-feed-watcher` skill in anthropics/claude-for-legal treats commentators and aggregators as secondary sources, since they report on primary regulatory action without being the primary source. It names IAPP, FPF, Hogan Lovells, Covington, Lexology, JD Supra, Artificial Lawyer and LawSites as examples. Their items get a `[secondary source]` tag in addition to the feed-name tag:

```
[IAPP Daily Dashboard] [secondary source]
```

When such an item describes a regulator action, the digest adds a "Trace to primary" note pointing to the regulator's site.